Five people run a small game studio, and the lead programmer wants to estimate how much monthly allowance they have for calling Claude from their dialogue-testing scripts. Three of them hold Standard seats on the studio's Claude Team plan and two hold Premium seats.

Team plans include monthly Claude API credits, pooled across all seats into one balance. A team with three Standard seats and two Premium seats receives $260 a month. If the studio hires a sixth person and adds another Premium seat, the next cycle's credits increase to $360. The rise arrives in the next cycle because the pool is calculated from the seats on the plan each time credits are deposited. The programmer should also keep the ceiling in mind as the studio grows, since the pooled monthly balance is capped at $500.